**I've shipped a few agents, and I'm tempted to give my next Claude API agent nothing but a shell. What do I gain and what do I lose?**

You gain breadth. A bash tool, through which Claude issues shell commands, provides broad programmatic leverage: it can perform almost any action.

The cost falls on your harness, the code that handles the tool calls Claude emits. With bash, all the harness receives is an opaque command string, and that string has the same shape for every action. A `grep` search, a `git push` and a `curl -X POST` request all arrive as the same kind of call, with no action-specific arguments to work with.

Starting with a shell is still reasonable. When you need to gate, render, audit or parallelize a particular action, move that action into its own dedicated tool.